**Our positions shift over time. I take it the practice profile in Claude for Legal's privacy plugin can change after the initial setup?**

It can, and it improves as you use the `privacy-legal` plugin. The practice profile is the configuration file at this path:

```
~/.claude/plugins/config/claude-for-legal/privacy-legal/CLAUDE.md
```

Two mechanisms prompt refinements. Skills tell you when an output relied on a default that you should tune, and the `policy-monitor` skill watches for drift between your policy and your practice and proposes updates.

You have three ways to make a change yourself: re-run setup, edit the CLAUDE.md file directly, or tell a skill to record a new position.